**How do I add Claude Code to my PATH so it sticks? Do I have to redo it every time I open a terminal?**

No, the fix is permanent, so you apply it once. In Zsh, the macOS default:

```bash
printf '\nexport PATH="$HOME/.local/bin:$PATH"\n' >> ~/.zshrc
source ~/.zshrc
```

The first command saves the line to your shell configuration file and prints nothing when it works. The second applies it to the current window; reopening the terminal does the same.

For Bash on Linux:

```bash
printf '\nexport PATH="$HOME/.local/bin:$PATH"\n' >> ~/.bashrc
source ~/.bashrc
```

Bash on macOS ignores `~/.bashrc` and needs a login file such as `~/.bash_profile`. With other shells, such as fish or Nushell, add `~/.local/bin` using that shell's own configuration syntax and restart the terminal. Verify with `claude --version`.